**Q: When I retire an old command from my Claude Code plugin, I can just delete the file in the next release, right?**

That skips a step. The plugin-structure skill in Anthropic's plugin-dev plugin (claude-plugins-official repository) advises deprecating gracefully, which means marking an old component clearly before you remove it.

Deprecation is one of four maintenance practices the skill gives for Claude Code plugins. The other three also apply to a release like yours. Update the version in `plugin.json`, the plugin's manifest, for each release. Document breaking changes, noting anything that affects existing users. Finally, test thoroughly by verifying that all components still work after your changes.